An identity administrator at a university registers applications in Microsoft Entra with certificate credentials. A colleague deploying the Claude apps gateway asks him for a client secret, and he has none to hand over.

No secret is needed. When an identity provider authenticates OAuth clients with a certificate instead of a client secret, as Entra does with certificate credentials, the gateway supports certificate client authentication. The colleague sets this in `gateway.yaml`, the gateway's configuration file:

```yaml
oidc:
  token_endpoint_auth_method: private_key_jwt
```

The private key and certificate go in a `client_assertion` block under `oidc`. Two conditions apply. The gateway server needs Claude Code v2.1.284 or later. And `client_secret` must be left out, because the gateway refuses to start when one is set together with `private_key_jwt`. The colleague deletes the leftover `client_secret` line from the template before the first boot.